**Adding an MCP server when you already have its card JSON**

With a Server Card's JSON already in hand, there is no need to give the MCP Inspector web client a URL or domain to fetch. The card, which describes a remote MCP server and its remotes, can be pasted in directly, and its remotes get configured just as they would after fetching. A link on the first step of the Server Card import dialog (Inspector 2.21.0 and later) leads to the place for pasting, which is named **Import from registry config**.